Assets = Liabilities + Equity is the formula Claude verifies on the data pack tab that reports financial position at period end, and a working capital calculation appears there too. Assets are split into current (cash, AR, inventory, prepaid, other) and long-term (PP&E, intangibles, goodwill, other). Liabilities are likewise current (AP, accrued expenses, current portion of debt, other) or long-term (long-term debt, deferred taxes, other). Shareholders' equity covers common stock, retained earnings and other items. The datapack-builder skill in the anthropics/financial-services repository places all of this on Tab 3, Balance Sheet.